A game studio's lead engineer has had every repository scanned for vulnerabilities and wonders whether anything is left to check. According to Anthropic's post "Preparing your security program for AI-accelerated offense", there is. The post describes autonomous external red-teaming, in which an AI offensive agent probes an organization's own perimeter from outside without credentials or source access, and says it can catch things that source scanning doesn't see. Its examples are forgotten hosts, exposed management interfaces, default credentials and misconfigured storage. On timing, the post ties the exercise to another routine it recommends, keeping a current inventory of every internet-facing host, service and API endpoint. The external red-teaming should run on the same cadence as that inventory refresh, so each time the studio updates its list of exposed systems, it also tests them from outside.